The `/build-dashboard` skill in Anthropic's Data Analyst plugin (`data`) also handles requests that come with only a description and no data. In that case it tells Claude to do three things: create a realistic sample dataset that matches the described schema, note in the dashboard that it uses sample data, and provide instructions for swapping in real data.